**If I can't send sampling parameters anymore, what values does the API use?**

I'm fairly new to this. I learned that Claude API version `2026-10-21` no longer takes `temperature`, `top_p`, or `top_k`. Will my outputs be generated differently once I delete them? We call a Claude 4.7 model.

**Answer:** Your sampling stays the same. With the three parameters gone, a `2026-10-21` request uses their default values, and for `temperature` that default is 1.0. This matches what a `2023-06-01` request does when it leaves the parameters out.

Some models already accepted nothing except the defaults, and Claude 4.7 and later models are among them. For those models, moving to the new version changes nothing about how they sample.